An expected success rate of 60% in the control group is entered as 0.60, and one of 75% in the treatment group as 0.75, because each expected proportion is requested as a number from 0 to 1. These two proportions, together with the study design, are what Claude is instructed to collect from the user when the primary endpoint is binary, for instance "Treatment success rate at 6 months". The instruction comes from Step 4 of the clinical-trial-protocol skill in Anthropic's anthropics/healthcare repository.